**New admin here. Where in the settings do I add Gong to Claude Tag, step by step?**

Open **Organization settings > Claude Tag > Claude's connectors** (claude.ai/admin-settings/claude-tag?access=connectors). Click **Add**, then choose **Gong** from the options. A connect form appears where you enter the Gong access key, the access key secret and the allowed websites. Clicking **Connect** saves the connector. Decide on scope before that last click: the first credential you add for a service from the **Claude's connectors** tab turns on in every workspace and channel the moment you save it.